**Where most organizations fall**

Most organizations are neither fully traditional nor fully AI-native in how they take software from idea to production; their practices land at some point in between. One extreme has handwritten code and humans reviewing every line. The other has AI-generated code and layers of agentic review. These two poles, the traditional software development lifecycle (SDLC) and the Claude-supported AI-native SDLC, are the ends of the spectrum laid out in Claude Academy's AI-native SDLC playbook.